**Our architect asked me in a design review what "beta header" actually means on Claude Platform, and I froze. What should I have said?**

You could have said that it is an opt-in value sent with a request to get early access. A beta header unlocks an experimental feature or a new model capability before it becomes part of the standard API. `compact-2026-09-04` is a concrete case: it is the header required for background compaction, a beta feature in which a summary of the conversation is generated while the conversation keeps going on its full history. In the Python SDK you supply it as `betas=["compact-2026-09-04"]` on `client.beta.messages.create`. The background compaction it enables is limited to select models.